**Q: I learn best from small examples. Are there simple demos of giving Claude tools through the API, like math or looking up a customer's order?**

A: Several Claude Cookbook recipes from April 2024, all by Alex Albert, fit that request:

- "Using a calculator tool with Claude" gives Claude a calculator tool for arithmetic.
- "Using the Wolfram Alpha LLM API as a tool with Claude" integrates that API as a tool for computational queries.
- "Note-saving tool with Pydantic and Anthropic tool use" uses Pydantic models to create validated, type-safe tools.
- "Creating a customer service agent with client-side tools" builds a chatbot with tools for customer lookup and order management.

The first two cover your math case, and the last one covers the order lookup.